**Worked example: moving a nightly build agent to async tools**

A team runs a build agent on `claude-sonnet-5-6`, a model that supports async tools. The agent submits work through batch processing, uses compaction on demand for long conversations, and reaches a ticket system through the MCP connector. Builds take several minutes, and the team wants Claude to keep working during them. Async tools on the Claude Messages API allow this: the application answers the build call with a `tool_result` whose `status` is `"running"` and supplies the final result when the build ends.

The team goes through its setup piece by piece.

Batch processing has to go for this workload, since async tools aren't available with it. The agent will call the Messages API directly from a loop that the team writes. The SDK's tool runner is no shortcut, because it can't return a running result and fails on the wait tool that Claude calls to pause.

Compaction on demand is likewise incompatible with async tools, so it is removed from these conversations.

The MCP connector belongs to a different category: it has limits alongside async tools, as do server tools, programmatic tool calling, server-side fallback and the `thread` field. Ticket lookups made through the connector can't be async calls. The build is exposed as a custom tool defined in each request, which makes it eligible.

Finally, the new loop tracks running builds. When Claude ends a turn to report progress, the loop waits for the build and sends its result in a new `user` message instead of exiting.